Being a Claude API customer is enough to use Claude Fable 5.2, but one model with the same capabilities asks for more. Your organization must first be verified through one of Anthropic's verification programs, for example the Cyber Verification Program. To start, ask your account team or submit an application to the program that covers your use case. The model behind this requirement is Claude Mythos 5.2.